**A process still alive after the pause request**

Finding activity from a session after pausing a self-hosted Claude Managed Agents agent doesn't mean that the pause failed. Anything the agent launched in the background lives as long as the session's pod or container does. With a worker that isn't inside a pod or container, it may outlive the worker too. These background processes call for stopping the sandbox yourself.